A company that sells contract-review software to law firms serves Claude inside its product, and several firms ask where safety data is stored and who reviews it. The team wants to know where to begin.

Enterprise Frontier Safeguards (EFS), in beta for customer traffic on Claude Platform, lets eligible customers use supported models with safety data in a bucket that the company or the customer holds. The company needs Anthropic's approval to offer it.

Every route begins with the same organization setup, performed once: accept the terms, connect a bucket, and create workspaces. After that, two answers decide the path. First, can end users send open-ended prompts and get open-ended output? Second, does the software company or the customer hold the key and bucket? The team should settle both answers before onboarding any law firm.